# Migration note: replacing a stored secret with a grant

An agent on self-hosted Claude Managed Agents currently reaches its MCP server through a secret kept in a vault credential. The plan is to switch to workload authorization grants (beta), so that the server gets an OAuth token for the agent by signing a short-lived JWT and trading it at the authorization server. The operator's server setup is already complete.

**Setup.** The developer's part has four stages, repeated per agent: declare the MCP server, have the authorization server allow the agent, create a vault holding a `wag` credential, and inspect the response. The declaration belongs to the agent, never the session. It carries the toolset and the exact URL, and it has no `auth` field.

**First evidence.** Start a session whose only vault is the one with the `wag` credential, request an MCP tool, and approve the call if it pauses for confirmation. Success appears as an `agent.mcp_tool_result` event containing the tool's answer. Next, run the request with no vault at all and expect a `session.error` event that shows `no credential is stored` for that MCP server's entry. These are the first two tests. Sessions with an unknown agent and a forbidden scope, followed by a log check, come next and must pass before agents rely on the grant.

**Retiring the old secret.** Wait until nothing uses the earlier secret, then revoke it at the place where it was issued. Delete its credential as well. Archiving is not a substitute, because an archived credential can leave its secret stored.